Some conversations with the Epilepsy Foundation's AI assistant Sage make great stories to pass along to the team, while others reveal a prompt-side problem that calls for a tighter guardrail. David-Alexandre Jost of the Foundation said he could identify both kinds after about six weeks of running a recurring analysis that improved with every edition. He attributed part of the improvement to his own weekly feedback about which conversations deserved attention. The analysis was a weekly report written with Claude Opus.